A compliance officer at an investment firm hears that automated advisors will soon propose trades. Her question is how the firm's rules get applied before an order goes out, and who produces the paperwork.

Anthropic's financial services guide to building autonomous AI agents says compliance and regulatory adherence embeds directly into advisory agents. Bedrock's private endpoints deploy Claude agents that are fine-tuned on specific compliance policies.

The check she is asking about is pre-trade compliance, which validates a trade while it is still a proposal. According to the guide, it tests proposed trades against mandates, restrictions and risk limits. At the same time, it automatically generates required documentation, including MiFID II reports. In this design, both the validation and the paperwork are part of the advisory agents themselves.